A Claude Enterprise organization whose admins have never touched the setting gets the merged chat and Cowork experience automatically on November 16, 2026, provided Chat and Cloud code execution and file creation are both on. With either one off, nothing activates that day, though enabling both after that date triggers it. An earlier on or off decision by an admin is kept. Owners and Primary Owners can disable it whenever they want in Organization settings > Capabilities; the setting is Chat and Cowork unified.